**Predictable dates for MCP extension behavior changes**

Implementers need to know when an extension's behavior may shift, and peers on an older protocol revision should not break when it does. The Model Context Protocol (MCP) meets both needs by tying Stable extension changes to core protocol revisions, which works because each request states the revision it uses. Purely editorial fixes are the exception and may land whenever needed. Projects already worked this way, as when `ext-skills` pinned its stable specification to `2026-07-28`. SEP-3392, created 2026-09-25, turned the habit into the rule for the Stable stage.